A newsroom's fact-checking agent runs its tools on an always-on server. The developer now wants a second setup, where a short-lived container starts for one job that another process has already picked up, does that job, and quits.

`EnvironmentWorker`, the SDK helper for self-hosted sandboxes in Claude Managed Agents (beta), has a method for each arrangement.

On the always-on server she calls `run()` in Python or TypeScript, or `Run()` in Go. It keeps going indefinitely and takes sessions as they arrive.

In the container she calls `handle_item()` in Python, `handleItem()` in TypeScript or `HandleItem()` in Go. It handles a single work item, a queued session, that a poller has already claimed. That poller can be `ant beta:worker poll --on-work` or her own code. The method returns once the worker finishes with the item's session, so the container can exit.